Communities, interests and keywords are the three kinds of Reddit ad targeting that Markifact names for its Claude plugin. Budget management, audience management and pulling reports appear in the same description, with changes held for the user's approval. Markifact attributes all of these functions to its Reddit Ads MCP, in the Claude marketplace listing titled Reddit Ads by Markifact.